**I'm new to administering Claude Tag. What are the clicks to hook up a tool like Sentry?**

You need the Owner role or the Claude Tag Admin permission. Open Organization settings > Claude Tag (claude.ai/admin-settings/claude-tag). Under **Claude's access**, which appears once **Enable Claude Tag in Slack** is on, choose the **Claude's connectors** tab and click **Add**. Search for the service in the **Add a connector** dialog and select it. Services Claude already holds a credential for show **Connected**, and unlisted services use **Custom connector** at the bottom. Enter the credential from an account dedicated to Claude, review the hosts under **Allowed websites** on the form's **Advanced** tab, and click **Connect**. The first credential added this way for a service is on in every workspace and channel once saved.